A blinking LED on Anthropic's example desk pet signals that an approval is pending, and the pet on the screen looks alert at the same time. The claude-desktop-buddy firmware names this state `attention`. When sessions are actively running, the animation is of the pet sweating and working, and that state is called `busy`. Both belong to the seven states of this ESP32 device, which pairs with the Claude desktop apps over BLE (Bluetooth Low Energy).